**Authenticating a script that posts into its own Claude Code session**

On native Windows, a script that connects to its Claude Code session's inbox socket and skips authentication is disconnected, and none of what it sent is delivered. The first line of the connection has to be a valid auth line:

```json
{"type":"auth","token":"<token>"}
```

Scripts on macOS, Linux or WSL 2 may send the same line but aren't obliged to. The value that fills `<token>` comes from the environment, where Claude Code exports it as `CLAUDE_CODE_MESSAGING_TOKEN`.